# Crash-Point Analysis: Running a Custom Tool Once (Managed Agents, C#)

A custom tool in Claude Managed Agents (beta) executes in the developer's own code. The agent emits a `BetaManagedAgentsAgentCustomToolUseEvent`, and the C# client replies with a `BetaManagedAgentsUserCustomToolResultEventParams`. No call may be started twice. Take a tool that places a parts order, executed by a function named `Run` with four steps:

1. Store `call.ID`.
2. Execute the tool.
3. Store the output.
4. Send the result.

Both stores go to storage that outlives the client, and they need to exist before any reconnect logic does. Here is what a restarted client does for each point of failure.

**Failure before step 1.** Nothing is stored, so the tool never began. The client handles the call normally, including any approval that it needs.

**Failure between steps 1 and 3.** An ID is stored with no output. The order may or may not have been placed. The client doesn't execute the tool, and it tells the agent so with an error result:

```csharp
await events.Send(session.ID, new() { Events = [new BetaManagedAgentsUserCustomToolResultEventParams
{
    CustomToolUseID = call.ID,
    Content = [new BetaManagedAgentsTextBlock { Text = "The outcome of this call is unknown." }],
    IsError = true,
}] });
```

Here `events` is `client.Beta.Sessions.Events`.

**Failure at step 4.** The output is stored, so the client sends it again without touching the tool.

The session's event history can't separate these cases. In all three it shows a call with no result, and a finished call whose result failed to send looks the same as one that is waiting. The history still has a job: the client reads all of it to find which calls lack an answer. During that pass, an event with no `ProcessedAt` is ignored and isn't counted as handled.